**Compliance API shared rate limit**

The Claude Compliance API rate limit is 600 requests per minute for each parent organization. It is a single budget, shared by every key under the parent (Compliance Access Keys and the Admin API keys of all linked organizations) and by every `/v1/compliance/*` endpoint. A standalone Claude Console organization has no parent, so the 600-request budget applies to the organization itself and is shared across its Admin API keys. An integration that needs a higher limit should contact its Anthropic representative.